**My output schema is a three-value enum. With thinking turned on, is there any room left for Claude to reason?**

*Classifier on Claude Sonnet 5. The label field is just this:*

```json
{ "type": "string", "enum": ["billing", "technical", "other"] }
```

There is, because the schema doesn't reach the thinking. For structured outputs on Claude 5.5 and earlier models, Claude Sonnet 5 included, the Claude API compiles the schema into a grammar, and the grammar's state resets between sections of the response. Thinking therefore stays free of the schema, however narrow that schema is, and the two features work together in one request.

One caution for enums on these models: the capitalization of a returned value can differ from your schema, with no error. Compare the label case-insensitively.